Priya sells handmade candles through her own Shopify store and on Amazon, sends her newsletters with Klaviyo, and keeps a product feed in Google Merchant Center. She is tired of opening four dashboards every morning and wants one place to check them and change things.

Windsor.ai for E-commerce, a plugin listed in the Claude marketplace, fits that setup. It lets users report on and update their stores, marketplaces and shopping feeds from Claude, working through Windsor.ai. Six platforms are covered: Shopify, Amazon Seller Central, WooCommerce, BigCommerce, Klaviyo and Google Merchant Center. All four of Priya's services are on that list, so both her reporting and her updates fall within what the plugin covers. Its marketplace page has an "Add to Claude" link for adding it.